With `caching` set on its tool definition, the Claude API's beta advisor tool takes advantage of how the advisor model's prompt grows. The prompt for call N equals the prompt for call N-1 with one more segment on the end, which keeps the prefix stable. Every call writes a cache entry; the following call reads up to that point and pays only for the delta. In `usage.iterations`, `cache_read_input_tokens` turns non-zero starting with the second `advisor_message` iteration.